**Questions and answers on Airmail MCP: settings, aliases and data**

*What is Airmail MCP?*
It is the MCP server that links Claude to Airmail, an email client for macOS, and supplies the tools listed for the Airmail plugin in the Claude marketplace.

*Does it reach beyond individual emails into account configuration?*
Yes. The tool list includes `get_account_settings` and `update_account_settings` for account settings, plus `enable_disable_account`.

*Are vacation settings covered?*
They have a pair of tools of their own, `get_vacation_settings` and `set_vacation_settings`. The verbs differ from the account pair: vacation settings use `set`, whereas account settings use `update`.

*Which tools deal with aliases?*
There are four. `list_aliases` is the one with a plural name, and `create_alias`, `update_alias` and `delete_alias` complete the set.

*Where does the connection to Airmail run?*
The Airmail listing in the Claude marketplace says that the bridge, its word for the link to the mail client, connects locally to Airmail on the user's Mac.

*Does a local connection mean that retrieved data is handled only on the Mac?*
No. The listing follows its statement about the local bridge with this sentence: "Data retrieved by AI tools is processed by your chosen AI provider." By the listing's account, reaching Airmail happens locally, and processing of the retrieved data falls to the AI provider that the user selected.